On November 19, 2025, platform.claude.com/docs opened as Anthropic's new documentation platform for Claude developers. It placed the documentation side by side with the Claude Console, which provided a unified developer experience. The site it replaced was docs.claude.com, and Anthropic stated that this previous docs site would redirect to the new location.